# Code review: restricting Claude around Slack guests

**Context.** The change uses the Anthropic Python SDK and the Claude Tag API (beta, Claude Enterprise organizations only) to stop Claude from answering while a Slack guest is in a channel, across one workspace.

```python
import anthropic

client = anthropic.Anthropic()

workspace = client.beta.organization.claude_tag.slack_workspaces.update(
    "slws_011CZkZnWa7xPc3uJfZe5LgT",
    settings={"guest_policy": {"type": "restrict"}},
)

print(workspace.settings.guest_policy)
```

**The identifier is right.** A workspace update takes the ID beginning with `slws_`, which List Slack Workspaces returns.

**The value is right.** `guest_policy` determines what Claude does while a Slack guest is present. It is sent as an object, and `{"type": "restrict"}` means that Claude doesn't answer while a guest is in the channel.

**Please note the side effect in the description.** A guest policy change on a workspace can end Claude's running sessions in the channels that inherit the policy. The channel-level equivalent carries the same risk in a smaller area: changing one channel's guest policy can end the sessions running there. The teams using those channels should know when this script will run.

**Coverage has a limit.** Channels that set their own guest policy don't take the workspace value.

**On the planned follow-up.** The author intends to add more entries to `settings` in the same call. Such a request succeeds or fails as a whole. If the API rejects any one setting for a workspace or a channel, it stores none of them, so a bad entry beside `guest_policy` would leave the restriction unapplied. Error handling should treat a rejection as "nothing from this request was saved" and resend the full set once the faulty setting is fixed.